**Self-test: optional fields on a Managed Agents CreateSession request**

Each item concerns session creation in the Claude Managed Agents beta (`anthropic-beta: managed-agents-2026-04-01`). A session is one run of a stored agent.

**1. What does this fragment cap, and at how much?**

```json
"budget": { "type": "limit", "max_list_cost": { "amount": "500", "currency": "USD" } }
```

It places a hard cap of $5 on the session's list-priced spend. `amount` is an integer string counted in cents, so $25.00 is written `"2500"`. No currency other than `USD` is available.

**2. A session was created without `budget`. Will a session update attach one?**
It will not. The field is create-only. An update may alter or remove a budget that exists, but it can never add one.

**3. True or false: `initial_events` may open with a `system.message`.**
False. `initial_events` sends events at creation and starts the agent loop in that same call, and it admits just `user.message` and `user.define_outcome`. System messages and every tool-result kind are excluded.

**4. A request has 40 initial events, and one is of a disallowed type. Are the other 39 accepted?**
No. Forty is within the maximum of 50, but validation is all-or-nothing, so the valid events are not accepted on their own.

**5. A `github_repository` resource has no `checkout`. Which code does the session get?**
It gets the repository's default branch. To select something else, set `checkout` to `{type: "branch", name: "..."}` for a named branch or `{type: "commit", sha: "..."}` for an exact commit.